To find out who collaborates on a Zoom task, an integration sends `GET /tasks/items/{taskId}/collaborators`, whose OpenAPI operation ID is `Getcollaboratorsofatask`. Bringing in more collaborators is a `POST /tasks/items/{taskId}/collaborators` request, named `addTasksCollaborators`. Dropping one is `DELETE /tasks/items/{taskId}/collaborators/{userId}`, named `removeTaskCollaborator`. The partner-built Zoom plugin for Claude files these three calls under the Collaborator tag of the Zoom Tasks API.